Some agent tasks call for working with files, running shell commands and looking things up online. When an application hands Claude such a task through Anthropic's APIs for hosted agents, Claude gets an isolated container that provides three things: web search, bash execution and full file system access. That container is where each session, or individual run, of Claude Managed Agents is carried out.